`anthropic.BetaSessionNewParamsAgentUnion` tells a new Claude Managed Agents session which agent to run, in the Go SDK's beta API. Its `OfString` variant takes the agent ID alone. Its typed variant, `OfBetaManagedAgentsAgent`, takes both an ID and a version, which binds the session to that exact agent version. Go SDK 2.16.0 and earlier spell the typed field `OfBetaManagedAgentsAgents`, with a final "s".

```go
Agent: anthropic.BetaSessionNewParamsAgentUnion{
    OfBetaManagedAgentsAgent: &anthropic.BetaManagedAgentsAgentParams{
        ID:      agent.ID,
        Version: anthropic.Int(agent.Version),
    },
},
```